**Q: People in our organization are uploading skills to Claude, and since those can include scripts, I'd like some check for anything harmful. Does Claude offer that, and on which plan?**

The feature you want is skill scanning, and it is offered on the Enterprise plan. Skills are folders of instructions, scripts, and resources that Claude loads for specialized tasks, and custom ones can carry executable scripts. Skill scanning checks uploaded skills, as well as uploaded plugins, for malicious content.

It is something an Enterprise organization can turn on, so confirm that your organization has enabled it rather than assuming uploads are already being checked.